**RBAC groups with owner access cannot be joined through an API invite**

When an RBAC group has a role attached that grants owner access, the Claude API will not add members to it (whether directly or by invitation), remove members from it or delete it. Those changes belong in the organization's admin settings in Claude. An invitation sent to `POST /v1/organizations/invites` that lists such a group in `rbac_group_ids` therefore fails with status 400, and `error.details.error_code` is `rbac_group_grants_owner_access`.